# What Claude for Financial Services Is and Who It Serves

Claude for Financial Services is Anthropic's offering that gives financial professionals AI assistance with three kinds of work: research, analysis and documentation. In practice, people use it to complete research tasks, to build financial models and to write investment documentation. The strongest fit is a user who has to get through large volumes of financial information and turn it into analytical outputs.

## The intended users

The product is aimed at people whose jobs center on financial data and investment analysis. Four groups are named:

- investment analysts at private equity firms and hedge funds
- corporate finance teams
- investment banking analysts
- portfolio managers and asset managers

## Where the data comes from

Claude for Financial Services links directly to financial data providers through integrations known as Connectors. Daloopa and Morningstar are available this way. With a Connector, an analyst pulls financial data straight into the analysis and does not have to switch between platforms to get it.

## An example of ongoing work

The assistance extends past one-time research into portfolio monitoring. For this task, Claude can track performance metrics, set actual results against budgets, and create standardized reporting. An asset manager, for instance, could ask Claude to compare a holding's actual results with its budget and to present the comparison as a standardized report. The task combines analysis, which is the comparison itself, with documentation, which is the report that carries it.